A support team lead has a plugin that already works well, and she wants only the ticket tool changed. She worries that asking Claude for help will turn into a review of everything in it.

Anthropic's cowork-plugin-customizer skill, published in the knowledge-work-plugins repository, calls this scoped customization: the plugin has no `~~` template placeholders left, and the user has named a specific part, as in "change the ticket tool". In this mode the skill tells Claude to read the plugin files to find the relevant sections and focus only on those. It says not to scan the entire plugin or present unrelated customization items.

Had she wanted to modify the plugin broadly, the skill's general customization mode would apply. There Claude reads the plugin's files to understand the current configuration, then asks her what she would like to change.